**Code review: a "reset" request for a Managed Agents session on Amazon Bedrock**

The pull request adds a helper that strips a Claude Managed Agents session (beta, header `anthropic-beta: managed-agents-2026-04-01`) of its MCP servers and metadata. It posts this body to `/anthropic/v1/sessions/{session_id}`:

```json
{"agent": {"mcp_servers": [], "tools": null}, "metadata": null}
```

**`tools: null` deletes the tools.** The description says the tools should survive. For both `agent.tools` and `agent.mcp_servers`, an empty array or null clears the list, and only omission preserves it. Please drop the `tools` line. The empty `mcp_servers` array is correct.

**`metadata: null` does not wipe metadata.** It is either ignored, or it fails the call with a 400 error and nothing gets saved. Each key has to be set to null by name.

**No check on session state.** An update to `agent` requires a session that is not running, so the helper needs to confirm that first. Note also that `tools` and `mcp_servers` are the only agent settings that can be updated mid-session, and that `"agent": null` is handled as though the field were missing.

**For the follow-up that edits tools.** These lists are full replacements, not merges: whatever array is sent becomes the new value, so it must include every tool to keep. Amazon Bedrock does not support `web_fetch` or `web_search`, and a `configs` entry naming either one returns a 400 error.

Suggested body, for a session whose only metadata key is `foo`:

```json
{"agent": {"mcp_servers": []}, "metadata": {"foo": null}}
```